**Q: I'm new to the Claude API. Halfway through a long chat I need to give Claude new instructions, but rewriting the system prompt kills my cache hits. Is there a gentler way?**

Yes. Keep the top-level system prompt unchanged and append a message with the `system` role to `messages[]`:

```json
{"role": "system", "content": "From now on, answer in bullet points."}
```

Prompt caching matches on the prefix, and this message lands after the cached part, so nothing earlier is invalidated. You don't need a beta header.

Mid-conversation system messages are supported on Claude Opus 4.8, 5, 5.5 and 5.6; Claude Fable 5, 5.1 and 5.2; Claude Mythos 5, 5.1 and 5.2; Claude Sonnet 5.5 and 5.6; and Claude Haiku 5.5.